The volunteer who inherited a rowing club's website has a list of chores. The membership page reads badly, the navigation still points to last season's regatta, the club has a web address of its own that isn't hooked up, and the committee keeps asking how many people visit. Starting over is out of the question.

The WordPress plugin for Claude is not limited to new sites. Its Claude marketplace listing says that users can also work on a site they already have, and names five jobs: refine pages, update menus, connect a domain, check traffic and update the design. Four of these match the volunteer's list directly, and the fifth covers a new look if the committee asks for one. The work is done through a conversation, and the site must be built on WordPress.com or work through the Jetpack plugin.